Whenever Mei's data team improves one of its shared Claude Code plugins, she posts a message asking analysts to go and get the new version. Half of them miss it and report problems that were already fixed.

The `autoUpdate` field removes that chore. It belongs to a marketplace entry under `extraKnownMarketplaces`, the settings key that registers a plugin catalog on each machine. With `"autoUpdate": true`, Claude Code keeps the marketplace and its plugins refreshing in the background. Mei's administrator can set it in managed settings, the organization-wide policy:

```json
{
  "extraKnownMarketplaces": {
    "your-marketplace": {
      "source": { "source": "github", "repo": "your-org/your-marketplace" },
      "autoUpdate": true
    }
  }
}
```

The field sits beside `source`, inside the entry for that one marketplace. A team that does not want background refreshing sets `"autoUpdate": false`, which turns it off.